A junior associate at a brokerage has been handed a ticker symbol and told her team will start writing about the stock. She has no model and no notes yet, and she wonders whether anything must be built before research can begin.

Nothing has to come first. Task 1, Company Research, of the initiating-coverage skill is fully independent: its only input is a company name or ticker symbol. The skill is part of the equity-research vertical plugin in Anthropic's GitHub repository anthropics/financial-services.

The task researches five subjects: the company's business, its management, its competitive position, its industry and its risks. The output is a Company Research Document of 6,000-8,000 words. The repository states that nothing in it is investment advice and that its agents draft work product for review by a qualified professional, so her team still has to verify the result.